`` `tool_use` ids were found without `tool_result` blocks immediately after `` is part of a 400 `invalid_request_error` from the Claude Messages API. In the follow-up to a mixed `tool_use` response, where client tool calls accompany a waiting server tool such as web search, it has two causes: text or other content placed before the `tool_result` blocks, or a missing `tool_result` block. The fix is a user message holding only `tool_result` blocks, one for each client `tool_use` block.